Console output of OpenTelemetry spans from the Anthropic TypeScript SDK can be assembled from the inside out, with three classes from `@opentelemetry/sdk-trace`. Begin with the exporter that does the printing, `ConsoleSpanExporter`. Wrap it as `{ exporter: ... }` and give that options object to `SimpleSpanProcessor`. Finally, list the processor in the `spanProcessors` array of a new `TracerProvider`, and register that provider ahead of the calls to be traced.

```typescript
const exporter = new ConsoleSpanExporter();
const processor = new SimpleSpanProcessor({ exporter: exporter });
const provider = new TracerProvider({ spanProcessors: [processor] });

trace.setGlobalTracerProvider(provider); // trace is from @opentelemetry/api
```